The fixed fields of a message thread (beta, Claude Messages API) form this list:

- `model`
- `tool_choice`
- `thinking`
- `mcp_servers`, apart from each server's authorization token
- `context_management`
- `output_config`
- the `skills` in `container`
- top-level `cache_control`
- the set of `anthropic-beta` values

A message thread stores a conversation server-side for a short time so that later requests send only new messages. Whatever value one of these fields has on the create request, each continue request in that thread must repeat.